A fintech team fixes Claude's Slack setup through code and expects its access to stay frozen. A developer then notices that Claude can reach a new repository in the payments channel.

Claude Tag read-only mode doesn't fully lock the access that Claude Tag Bundles give. A Bundle holds things such as instructions, repositories, plugins, credentials, and domains, and people edit those contents in claude.ai. With the mode on, an organization owner or a Claude Tag admin can still create a Bundle or change what it holds. Some other people can make limited changes.

A channel's own Bundle is more open: people who can edit that channel can also change its contents. The developer should check both the shared Bundles attached to the channel and the channel's own Bundle. The Claude Tag API is a beta for Claude Enterprise organizations only.